**Troubleshooting: an MCP App in Claude can't reach an external origin**

*Symptom:* An MCP App, an interactive interface shown inside a Claude conversation, fails to fetch data, load an asset, or display an embedded site. The browser console may show a Content Security Policy error.

*Check 1: Is the origin declared?* Claude blocks all external origins unless the `ui://` resource declares them in `_meta.ui.csp`. An origin that isn't listed stays blocked.

*Check 2: Is the declaration in the right place?* The `csp` object belongs on the content item that your `resources/read` handler returns, together with the resource's other `_meta.ui` settings. Every `ui://` resource declares its own origins.

*Check 3: Does the field match the request type?* A `fetch` call, an `XMLHttpRequest`, or a WebSocket needs its origin in `connectDomains`. A script, style, image, font, media file, or web worker needs its origin in `resourceDomains`.

*Check 4: Can Claude read the entry?* Begin each entry with its scheme, such as `https://` or `wss://`. In `connectDomains` and `resourceDomains`, Claude drops an entry that it can't read and applies the remaining ones. One origin can therefore fail while its neighbors in the same list work. Requests to the dropped origin produce the Content Security Policy error in the console.

*Check 5: Is the failing element an iframe?* Origins embedded in an `<iframe>` go in `frameDomains`, but listing them is only half of the requirement. Claude must also allow those origins for your connector.